**Q: My Zoom login is failing and I'd like to check the basics before I sink an afternoon into it. Does the Zoom plugin's OAuth skill link to anything beyond its main page?**

Yes, the `zoom-oauth` skill in the Zoom plugin for Claude (anthropics/knowledge-work-plugins) points to several supporting files. The one that fits your case is `RUNBOOK.md`, a 5-minute runbook of preflight checks to run before deep debugging. For error codes 4700-4741, it links to `troubleshooting/common-errors.md`. Two concept pages explain the background: `concepts/oauth-flows.md` covers which flow to use and how each works, and `concepts/token-lifecycle.md` covers expiration, refresh and revocation. Its production examples link, `examples/s2s-oauth-redis.md`, is described as covering Redis caching, MySQL storage and auto-refresh.